Keeping an agent's notes per `engagementId` in a side-panel app, so that the app survives context switching, is one example of a Zoom Contact Center build. Launching browser chat/video campaigns from web tags is another, as is giving customers a native mobile app for chat, video or scheduled callback. All three are among the high-level scenarios that the Zoom plugin for Claude names in the skill `build-zoom-contact-center-app`.